A compliance lawyer at a lending company opens her first regulatory digest and wonders why a finalized rule sits at the top while a commissioner's speech barely shows up. The ordering comes from the reg-feed-watcher skill, part of the regulatory-legal plugin in Anthropic's claude-for-legal GitHub repository. In Step 2 (Classify), it gives every pulled item a materiality tier, matched against the threshold in `~/.claude/plugins/config/claude-for-legal/regulatory-legal/CLAUDE.md`.

The item type sets the starting point. A final rule is usually "always material". A proposed rule, also called an NPRM, is usually "review-worthy", and its comment deadline is always logged. Guidance is review-worthy. A speech, blog post or statement is FYI or skipped, depending on her threshold. The skill treats this filter as its main value, since unfiltered feeds are noise.